By Friday, the owner of a coffee-subscription shop has to pick between two prompts for her brewing-advice bot on the Claude API. The developer who audited the eval, the scored test set behind that choice, holds thirty observations and plans to send them all for completeness.

Anthropic's eval health checklist advises against an exhaustive or preachy report. The findings worth including are the handful that matter for the decision the user is making, because listing every deviation from an ideal eval buries them. The developer tests each observation against the owner's actual question of which prompt is better. Two bear on it: the noise floor, the size of score difference that chance could produce, exceeds the gap between the prompts, and the judge gives varying verdicts on identical answers. Those two make up the report.